**Worktrees, subagents and cross-session messaging in Claude Code**

Worktrees are one of several ways Claude Code supports parallel work. A worktree, which is a separate git working directory with its own files and branch, isolates file edits. Subagents do a different job: they split work up inside a single session. Cross-session messaging lets Claude pass findings between the sessions that run in your worktrees. Worktrees and subagents aren't an either-or choice, since Claude Code can use the two together.